`%pip install` lines in notebook cells are updated during an `anthropic` Python SDK 0.x to 1.x upgrade, together with the code strings around them, whenever the notebook is within the upgrade's scope. An `.ipynb` file is JSON, so text searches match inside its cell sources and the edits are made to those strings. The file has to remain valid JSON afterwards.

```bash
rg -n -F "%pip install" notebooks/
```